When a remote Model Context Protocol (MCP) server offers a large tool set, a Claude Messages API request using the beta MCP connector can hold tool descriptions back from the model at first and rely on the tool search tool to search the set. The switch for this is `defer_loading: true`, whose default is `false`. Turning a tool off altogether uses a different boolean, `enabled`, which is `true` unless changed. An `mcp_toolset` accepts either option for all tools in `default_config` or for a named tool in `configs`.

```json
{
  "type": "mcp_toolset",
  "mcp_server_name": "google-calendar-mcp",
  "default_config": {"defer_loading": true}
}
```